**Producing JSON-LD for Article, Product, FAQ or HowTo pages**

Schema markup for the Article, Product, FAQ and HowTo types, among others, can be generated inside Claude Code as JSON-LD, a structured data format. The SearchFit SEO plugin provides this, and its page in the Claude plugin marketplace calls the result "ready-to-paste JSON-LD structured data." The slash command that creates it is `/generate-schema`:

```
/generate-schema
```